**GitHub integration in Claude**

The GitHub integration is a feature built into Claude that brings repository content into your work with Claude. It takes two forms: you can add a GitHub repository to a conversation, or you can add selected files and folders from a repository to a project, which is a workspace where several chats share background documents. Once the content is added, Claude can read your code and use it as context when it answers development questions.